An exception in one browser step crashes a crowdfunding-campaign tracker outright, and its result-building code is scattered over several files. The developer wants a single Python function that handles one turn of Claude's browsing safely.

For the browser use tool (`browser_toolset_20260801`), this pattern runs calls in order, echoes `toolset_name`, converts exceptions into error results, and skips everything after the first failure. `handle_browser_action` is the app's own dispatcher, and other declared tools get routed at the `continue` line:

```python
def process_tool_calls(response):
    results, failed = [], False
    for block in response.content:
        if block.type != "tool_use" or block.toolset_name != "browser":
            continue
        result = {"type": "tool_result", "tool_use_id": block.id,
                  "toolset_name": "browser"}
        if failed:
            result["content"] = "Not executed: an earlier action in this turn failed."
            result["is_error"] = True
        else:
            try:
                result["content"] = handle_browser_action(block.name, block.input)
            except Exception as err:
                result["content"] = f"Error: {err}"
                result["is_error"] = True
                failed = True
        results.append(result)
    return results
```

The returned list goes into the next `user` message. The Python SDK also has a browser toolset class, in beta; this function is for handling the calls yourself.